Zero data retention and HIPAA eligibility are two data-handling statuses listed for Claude Platform features, and a request to `/v1/messages` that stops Claude from reasoning up front qualifies for both. The zero data retention status carries a condition: restrictions apply to Covered Models. The feature holding these statuses is turning off thinking, set through `thinking.type` on the select models that allow it, including Claude Sonnet 5.5 and Claude Haiku 5.5.